The `Output preference` line in Anthropic's Small Business plugin holds one of six stored values, each matching an option in a multiple-choice question put to the business owner. `visual artifacts` means a styled HTML artifact page. `docx` means Word documents, and `md` means plain markdown or text files. `notion` produces Notion pages, while `canva` produces Canva Docs. The last value, `best for skill`, corresponds to the option worded "Whichever fits the moment."